List RBAC Group Claude Code Managed Settings is an endpoint of the beta Claude API. It returns the RBAC (role-based access control) Groups that have Claude Code managed settings, and it sorts them so that the group with the highest precedence comes first.

```
GET /v1/organizations/claude_code/managed_settings/rbac_groups
```

The path has no `{rbac_group_id}` segment, because the call covers the set of groups rather than a single one.